An IT lead named Tomasz is reviewing a colleague's request for Zoom permissions for a reporting tool that only uses dashboard data. He wants to know whether any of those permissions would be a write, update or delete permission.

The granular scopes reference in the partner-built Zoom plugin, part of Anthropic's knowledge-work-plugins repository, maps Zoom API endpoints to OAuth permission strings called granular scopes. In its Zoom Account Dashboards table, every endpoint uses a read scope of the form `dashboard:read:<resource>`, and each appears in two variants:

```
dashboard:read:list_meetings:admin
dashboard:read:list_meetings:master
```

The table lists no write, update or delete dashboard scopes, and no dashboard scope without a suffix. Tomasz can therefore check the request against the pattern: each entry should begin with `dashboard:read:` and end in `:admin` or `:master`. Anything else does not match a listed dashboard scope.